# Worked Example: Connecting Cursor to Slack by Hand

A developer on macOS wants the AI assistant in Cursor to work with a Slack workspace whose administrator has already approved MCP integration. The Slack plugin offers an Add to Cursor button, but this developer chooses to configure the Slack MCP server, Slack's hosted service, manually.

Pressing `Cmd+,` opens the settings. The menu path Cursor → Settings → Cursor Settings leads to the same screen, and on Windows/Linux the shortcut is `Ctrl+,`. The developer clicks the MCP tab and adds this configuration:

```json
{
  "mcpServers": {
    "slack": {
      "url": "https://mcp.slack.com/mcp",
      "auth": {
        "CLIENT_ID": "3660753192626.8903469228982"
      }
    }
  }
}
```

Cursor's version uses an `auth` block with `CLIENT_ID`. Claude Code's configuration for the same server has an `oauth` block with `clientId` and `callbackPort` instead. After saving, the developer clicks the connect button that appears and authenticates into the workspace.

With setup finished, requests are written in natural language. The developer tries three examples from the plugin's README:

- "Search for messages about the product launch in the last week"
- "Show me the conversation thread from that message"
- "Send a message to #general channel saying the deployment is complete"

Had a question or an integration issue come up, the README names two places to turn: the official Slack MCP server documentation at https://docs.slack.dev/ai/mcp-server/ and the workspace administrator.